**Lab exercise: diagnose a rejected ID token from its header**

*Topic:* Sign in with Claude (beta; endpoints, parameters and behavior can change).

**Setup.** A test sign-in fails because the service rejects the ID token. The service is configured to expect RS256. The token's header contains these values, with a placeholder for the key ID:

```json
{ "alg": "ES256", "kid": "<key id>" }
```

**Step 1: compare.** The `alg` value names the algorithm that signed the token. It reads ES256 while the service expects RS256, so the two differ. Anthropic signs with ES256 until an app is switched, which makes this mismatch possible on an app that has never been reconfigured.

**Step 2: choose a fix.** Three approaches exist, and the first that fits is used. Setting the library or service to ES256 comes first, provided it can verify ES256. Switching the app to RS256 is second, for software that can't verify ES256. Verifying the signature yourself is third, for when no library selects the key.

**Step 3: apply the first approach.**

- If the service is WorkOS, open the OIDC connection's **Advanced settings** and set the WorkOS **ID token signing algorithm** to ES256.
- If it is Spring Security with OAuth 2.0 login, configure a resolver that returns ES256 as the expected algorithm.

**Step 4: predict.** What does `alg` say on the next token? It still says ES256. The step 3 change altered what the service accepts and nothing else, because Anthropic's signing algorithm changes only through the app's switch in the Claude Console.